A grant writer, Aisha, attaches five documents to a message each time she wants a revision, then moves Claude's text into her own files and renames everything herself. She wants the finished drafts to land where her project already lives.

A working folder in Claude Cowork does this. When she picks a folder on her computer in the Claude desktop app, she automatically authorizes Claude to read and write in it. Claude can open her files, edit them, create new ones and organize them.

Write access is the difference from attachments. With a working folder, Claude goes beyond reading what is there and saves completed work back to the same place. Aisha should keep in mind that choosing the folder is itself the authorization, so her existing drafts in it become files that Claude can change.